Amara works in a bright office and keeps her terminal on a white background. Her security scan opens in dark colors that do not match it.

Dark is the default in the full-screen view of the Claude Security plugin for Claude Code. Adding `--light` changes it:

```
claude-security --tui --provider anthropic --light
```

The matching option `--dark` selects dark colors. With neither option, the view is light only if the `COLORFGBG` variable names a light background.

There is one case in which the options have no effect. When the view runs with 16 colors or with no color, it uses the colors of the terminal itself, and `--light` and `--dark` do nothing.